**Q: We're building a progress view for our users. Where does information about a dynamic workflow show up, and can we see what individual agents are doing?**

There are two levels to draw on in Claude Managed Agents (beta). A workflow run is the server's background execution of a program, written by the agent, that runs many agents in phases. Events about the run itself arrive on the session's event stream, so that is the stream to read for run-level progress. For detail, each agent taking part in the run does its work in a session thread. You can list those threads, read them, and stream them, which lets your view drill down from the run to a single agent's activity.